**Forum thread: "Added top-level `cache_control`, still no cache hits" (Claude API, Python SDK)**

**mkoh:** I pass `cache_control={"type": "ephemeral"}` to `messages.create()`. My prompt is long, yet repeated calls never seem to reuse it. The builder looks like this:

```python
tools = build_tools(user)
topics = "\n".join(t for t in topic_set)   # topic_set is a set
system_text = f"Req {uuid4()} at {time.time()}\n{RULES}\n{topics}\n{json.dumps(faq)}"
```

**rhea_dev:** The argument itself is right. It is the simplest way to enable Claude prompt caching and puts the breakpoint on the last cacheable block for you. A hit still requires the bytes before that breakpoint to match an earlier request, and yours can't. `uuid4()` and `time.time()` lead the system prompt, so each request has a prefix nobody sent before. `datetime.now()`, a request ID, or in JavaScript `Date.now()` and `crypto.randomUUID()`, would do the same.

**tobias:** Two more remain after that. Looping over a `set` and calling `json.dumps` without `sort_keys=True` are both non-deterministic, so equal data can render as unequal bytes. Use `sorted(topic_set)` and `json.dumps(faq, sort_keys=True)`.

**mkoh:** And the tools? Each user gets a slightly different list.

**tobias:** Then users share nothing. Tools render at position 0, ahead of `system` and `messages`, so a per-user set changes the very start of the prompt.

**mkoh:** My final question differs on each call. Is the automatic marker enough?

**rhea_dev:** That case calls for fine-grained placement, which the top-level form doesn't give you. Mark the end of the shared part yourself. You get up to 4 breakpoints per request, on tool definitions, system text blocks, or `text`, `image`, `tool_use`, `tool_result` and `document` blocks in messages.